Copying text by hand is how tickets currently reach the classifier at a solar panel installer. A dispatcher pastes each homeowner's message into a small tool that asks Claude for the ticket's intent, and the developer who built the tool wants the pasting to end.

A Claude ticket router can receive tickets in two ways. The first is push-based: the ticketing system sends a webhook event to your routing service, which classifies the intent and routes the ticket. The second is pull-based: your code fetches the latest tickets on a schedule that you set and routes them at pull time.

To replace the dispatcher's manual step, the developer checks which APIs the installer's ticketing system offers, picks the approach that those APIs support, and wraps the classification script in a service. That wrapping is required for both approaches.